**Q: Return a dict, raise a built-in exception, or raise ToolError: which is right for reporting a failed MCP tool call in Python?**

Raise `ToolError`. In version 2 of the MCP Python SDK, it is the only one of the three that both sends your error message to Claude and sets `isError`, the result field that marks a failure, to true.

| Code in your tool | Error message sent? | `isError` set to true? |
|---|---|---|
| `raise ToolError("...")` | Yes | Yes |
| `return {"error": "..."}` | Yes | No |
| `raise ValueError("...")` | No | Yes |

Returning the message makes the failure look like a successful answer. Raising an ordinary exception such as `ValueError` leaves Claude guessing at the cause. Import the class with `from mcp.server.mcpserver.exceptions import ToolError`.